**I'm filling in `enabled_events` for a Claude organization webhook and looking for something like `cmek.failed`. What are the key events actually called?**

They start with `external_key`, because the Admin API's term for a customer-managed encryption key (CMEK) is "external key." Organization webhooks, in beta on the Claude API with the header `webhooks-2026-10-07`, have two of them:

- `external_key.failed`: your key management service (KMS) keeps refusing Anthropic's use of a key. Typical causes are someone disabling the key or removing Anthropic's access to it.
- `external_key.recovered`: Anthropic has already sent `external_key.failed`, and the key works again when Anthropic uses it.

An endpoint receives the event types listed in its `enabled_events`, so include both names if you want to hear about failures and recoveries.